**More session records than conversations**

A count of local sessions from the Compliance API (Claude Enterprise, sessions run on users' machines) can exceed the number of conversations a researcher remembers having. One cause is background work that the app does for itself and that is listed separately: naming a conversation and, on newer app versions, the reviewer and delegation tracks. Another is an app update, since some updates split a continuing conversation into two sessions. With older app versions, part of the background work instead appears as additional messages within the conversation's transcript. These are expected behaviors of Claude Science.